**For a full Compliance API sandbox, can I sign up for the Console org with any email, or does it matter?**

It matters. Create the Claude Console organization yourself at `platform.claude.com`, and use the same email address as for the Claude Enterprise organization it will be linked to. The Enterprise half is obtained another way: to get a Claude Enterprise sandbox organization provisioned, contact your Anthropic representative. If you already have a Claude Enterprise organization, its primary owner can enable the Compliance API directly in claude.ai. After both organizations exist, they are linked under one parent so that the sandbox can exercise every Compliance API endpoint.